A DevOps engineer named Tomás is moving a nightly report job into his company's AWS setup. The job kicks off a Claude agent, and his script still points at `api.anthropic.com`. He knows his region but cannot tell where it belongs: a header, a query string or the body.

For Claude Managed Agents on Claude Platform on AWS, the region is part of the hostname. A session, which runs an agent in a chosen environment, is created with a POST request to the beta Create Session endpoint at this address:

```bash
https://aws-external-anthropic.$AWS_REGION.api.aws/v1/sessions
```

The path `/v1/sessions` matches the direct Claude API, so only the host portion of the URL changes. Tomás sets `AWS_REGION` in the job's shell and lets the URL expand it. He also replaces the API key header with AWS SigV4 signing and keeps `anthropic-beta: managed-agents-2026-04-01` in the request.